Creating a Zoom Doc, or retrieving one that already exists, calls for a server set aside for that work. In the partner-built Zoom plugin, found under `partner-built/zoom-plugin` in the anthropics/knowledge-work-plugins repository, the zoom-mcp skill directs both tasks to a dedicated MCP server. Its instruction reads: "Use the dedicated `zoom-docs-mcp` server for Zoom Docs creation and retrieval." The server to reach for is therefore `zoom-docs-mcp`.